A proxy set with `HTTPS_PROXY`, certificate settings, and other parts of the network path lie outside Claude Code's provider restriction. The same goes for the variables that hold a cloud provider's credentials and tenancy. An administrator who limits a machine to certain API providers is restricting which services sessions may use, and none of these values are evaluated as part of that. The restriction is the managed `allowedProviders` list, which requires Claude Code v2.1.285 or later.